`X-Forwarded-*` headers don't reach an MCP server through a Claude Enterprise MCP tunnel. The tunnel's proxy removes them from requests, along with `Forwarded`, `X-Real-IP`, `Cookie`, and similar headers, and it doesn't add forwarding headers of its own. The `Host` header holds the host and port of the route's internal URL. For a server that builds its public URL from `Host` or from forwarding headers, set the tunnel hostname in the server's configuration.